**`allowed_domains` on `web_search`**

On the `web_search` tool in Claude Managed Agents (beta), `allowed_domains` names the sites you want results from, so that results come only from sites you trust to be accurate. Search results include text from pages, which means the list also limits which sites' text reaches the agent. The list does not stop the search query from reaching the search provider.